Before a budget meeting, the operations manager of a small biotech was asked to list every kind of outside tool that Anthropic's Bio-Research plugin is built to connect with, so that each could be matched to a team.

The plugin, found in the `anthropics/knowledge-work-plugins` GitHub repository, defines nine connector categories. Each has a placeholder, a name starting with `~~` that plugin files use for whatever tool the user connects in that category:

- Literature: `~~literature`
- Scientific illustration: `~~scientific illustration`
- Clinical trials: `~~clinical trials`
- Chemical database: `~~chemical database`
- Drug targets: `~~drug targets`
- Data repository: `~~data repository`
- Journal access: `~~journal access`
- AI research: `~~AI research`
- Lab platform: `~~lab platform`

Because the plugin describes its workflows by category and not by product, these nine headings are the right level for her list.